A sales manager reviewing Claude's write-ups sees a contact called a Gatekeeper and wants fuller definitions. She also wants to read the thinking behind the suggested opening lines before coaching her team.

The contact-research skill in the partner-built Common Room plugin (anthropics/knowledge-work-plugins) lists a reference file for this: `references/contact-signals-guide.md`. It holds three things: full field descriptions, a Spark persona guide, and conversation starter principles.

Spark is Common Room research that gives professional background, influence signals and a persona, which is one of Champion, Economic Buyer, Technical Evaluator, End User or Gatekeeper. The persona guide in that file is where she should look for her first question, and the conversation starter principles address her second. The skill's main file, `partner-built/common-room/skills/contact-research/SKILL.md`, carries the lookup steps and profile template and points to the guide for this detail.